**Our Claude app turns a screenshot into a plot. I planned to get the grading approved first and share the images afterwards, since they're bulky. Any problem?**

Yes, the order is backwards. A reviewer can't approve grading without having read its raw material, and here that includes both the input screenshot and the generated plot. The same holds for input PDFs, generated HTML or SVG, and any file the model wrote. Make them visible before you ask for sign-off.

In the `/claude-api build-eval` workflow, the method depends on which `report.html` you have. With the full viewer, fill the `attachments` slots so the artifacts render in the Transcripts tab. With the lite report, name the artifact paths in your handover message.